When Anthropic has verified a developer's identity, that developer's plugins in the Claude marketplace show the Verified developer tier. One plugin with this tier appears under both the Marketing category and the Websites category and supplies analytics skills for Threads. Its maker is Automations.app, and it is listed as Threads Insights - Automations.app.